**Q: I thought Claude's Small Business plugin was only for bookkeeping and sales. Could it help us go after grants or bid on work?**

It covers that too, with the `grant-rfp-writer` skill. The skill finds grants and bids your business qualifies for, tells you which ones are worth pursuing, and drafts the application. By default it uses Docusign, Google Calendar, Trello, and either Google Drive or Microsoft 365. Run it by typing `/` in the chat bar and picking it, or by describing the job in plain English. As with every skill in the Small Business plugin, the application is a draft and nothing is sent until you approve it.